After a change leads to an error message or a failing test, a developer may be tempted to reword the request and try again. Rewording is much less effective than showing Claude what went wrong. The better move is to copy the error text or the failing test and paste it in as the next message. Feeding the failure back this way is the recommended fix for wrong results from Claude Code.